**I keep searching Zoom's sample code for "Virtual Agent" and the names don't line up with the docs. Am I looking in the wrong place?**

You may be running into a naming mismatch that the virtual-agent skill of the Zoom plugin for Claude flags as version drift. According to that skill, Zoom's documentation now uses "Virtual Agent" naming, while the official sample repositories still contain older names, specifically `virtual-assistant` and `liveSDK`. The skill warns that this older naming can mislead both search and code mapping, that is, matching what the documentation describes to the sample code. Finding `virtual-assistant` or `liveSDK` in an official sample therefore fits what the skill reports and does not by itself mean you have the wrong repository.